`ES256` and `RS256` appear in both algorithm lists of the discovery document for signing in with Claude (beta), but the lists serve different purposes. `id_token_signing_alg_values_supported` covers ID token signatures, holds only those two values, and each app uses one of them. `token_endpoint_auth_signing_alg_values_supported` covers token endpoint authentication and is longer: `ES256`, `ES384`, `ES512`, `ML-DSA-44`, `ML-DSA-65`, `ML-DSA-87`, `PS256`, `PS384`, `PS512`, `RS256`, `RS384`, and `RS512`.